Stateful sessions are the basis of Claude Managed Agents (beta): a transcript stays stored until you remove it by deletion. When checking which data-handling arrangements apply to the product, note two current limits. Coverage under a HIPAA Business Associate Agreement (BAA) is not available for it. Nor is it eligible for Zero Data Retention (ZDR), apart from self-hosted Managed Agents under Legacy ZDR.